**How to enable server-side refusal fallbacks for Claude Fable 5.2 in PHP**

A refusal fallback retries a refused request on another model. The Claude API does this only when asked, so a refused Claude Fable 5.2 request without fallbacks ends at the refusal. For new code that calls `claude-fable-5-2`, the recommended default is to opt in with the server-side `fallbacks` parameter.

1. Send the request through the beta messages call of the Anthropic PHP SDK, `$client->beta->messages->create()`. The feature is in beta, and the parameter belongs on that call.
2. Name the fallback model, `claude-opus-4-8`, in `fallbacks:`. The argument is an array of entries, each with a `'model'` key.
3. Add the beta header `server-side-fallback-2026-07-01` through `betas:`.

```php
use Anthropic\Client;

$client = new Client();

$message = $client->beta->messages->create(
    model: 'claude-fable-5-2',
    maxTokens: 16000,
    fallbacks: [['model' => 'claude-opus-4-8']],
    betas: ['server-side-fallback-2026-07-01'],
    messages: [
        ['role' => 'user', 'content' => 'What is the capital of France?'],
    ],
);
```

These steps apply where the provider supports server-side fallbacks. On a provider that lacks such support, the PHP SDK offers a client-side counterpart called `RefusalFallbackMiddleware`, which retries refused `->beta->messages` calls on the fallback model from inside your application. Where the server can perform the fallback, the `fallbacks` and `betas` arguments shown above do that job.